**Runbook: checking Claude user profile attribution after a gateway deploy**

*When to run it:* after any change to a proxy, gateway or request path. Such a change can drop the `anthropic-user-profile-id` header or omit the `uprof_` ID of the end customer. The response will not show the loss, because Claude API responses do not repeat the ID.

**Step 1. Count outbound gaps.** With the ID logged on each request, count end-customer requests that left without one. This measures what was sent, and a header lost further along the path stays invisible.

**Step 2. Open one request.** On the Claude API, find a recent request on the Logs page of the Claude Console and look for **User profile**, which shows the ID if the request carried one. The page holds 30 days of Messages API requests. Batch, Claude Code, Claude Agent SDK and Claude Managed Agents requests are not listed.

**Step 3. Measure what arrived.** This step works on the Claude API and on Claude Models on Google Cloud (Anthropic managed). Call the usage endpoint of the Usage and Cost Analytics API, which is in beta and needs its beta header, with these parameters:

```text
group_by[]=user_profile_id
limit=1000
```

Leave out `time_bucket_width` and pick a short, recent range, such as one day.

**Step 4. Compare.** Fetch every page of the report. Each profile with usage has a row, and the row where `user_profile_id` is `null` holds usage that named no profile. Set its `requests` against the total across all rows.

**Step 5. Escalate.** If doubt remains, ask your account team what share of end-customer requests carry an ID.